Kwame has written a metadata document describing his weather-data Model Context Protocol (MCP) server, so that clients can learn about it before connecting. He is now editing his routing rules and has to pick a path for the file. His first guess was a folder of static assets on another host.

The document is an MCP Server Card, and SEP-2127, the proposal created on 2026-01-21, addresses hosting directly. A card can be hosted at any unreserved URI, so a separate host is permitted. The proposal also reserves a recommended location, formed by appending `/server-card` to the server's Streamable HTTP URL:

```
<streamable-http-url>/server-card
```

If Kwame's server were at `https://weather.example.com/mcp`, the recommended location would be `https://weather.example.com/mcp/server-card`. He can follow that recommendation or keep the card at another unreserved URI.